checking-payments is a component of the Wingspan plugin for Claude. It looks up two things: what a company owes its contractors through Wingspan, and what has happened to a particular payment. Its description gives the kinds of question that it is meant for, among them "what do we owe", "what did we pay last month" and "how much is outstanding".